**`pytest shopping-agent/core/tests`**

This command runs the tests for the shopping agent core in Anthropic's anthropics/commerce-agents repository:

```bash
pytest shopping-agent/core/tests
```

The core is the directory `shopping-agent/core`, which is the Python package `shopping_agent`. It holds everything that the shopping agent's three paths agree on, including modules such as `types.py`, `backend.py`, `config.py`, `gates.py` and `executor.py`.